# Questions and answers on exact names in the Zoom Video SDK for Windows

Identifiers in the Zoom Video SDK for Windows do not all follow one pattern. The answers use the spellings in the Windows API reference of the partner-built Zoom plugin in Anthropic's knowledge-work-plugins repository.

**How is the flag for auto-loading multiple streams spelled?** It is `autoLoadMutliStream`, with "Mutli", in `ZoomVideoSDKSessionContext`. The same structure has `sessionIdleTimeoutMins`, which defaults to 40 minutes and treats 0 as never timing out.

**Is the jitter field lowercase?** No, it is `Jitter`. It sits with `latency`, `packetLossAvg` and `packetLossMax` in two structures: `ZoomVideoSDKSessionAudioStatisticInfo`, which adds `frequency`, and `ZoomVideoSDKSessionASVStatisticInfo`, which adds `frame_width`, `frame_height` and `fps`.

**Are dimensions always `frame_width` and `frame_height`?** `ZoomVideoSDKVideoStatisticInfo` and `ZoomVideoSDKShareStatisticInfo` use `width` and `height` instead, alongside `fps` and `bps`.

**Do all message classes start with `IZoomVideoSDK`?** Three of the five session and message classes do: `IZoomVideoSDKChatMessage`, `IZoomVideoSDKSessionDialInNumberInfo` (dial-in info) and `IZoomVideoSDKPhoneSupportCountryInfo` (phone country info). The transcription language and transcription message classes are `ILiveTranscriptionLanguage` and `ILiveTranscriptionMessageInfo`.

**What about subsessions?** Of the four classes in the subsession group, only `IZoomVideoSDKSubSessionParticipant` has the long prefix. The others are `ISubSessionKit`, `ISubSessionUser` and the help request handler `ISubSessionUserHelpRequestHandler`.

**Which groups are consistent?** All three file transfer classes carry the prefix: `IZoomVideoSDKFileTransferBaseInfo`, `IZoomVideoSDKSendFile` and `IZoomVideoSDKReceiveFile`. The four broadcast classes share a longer stem: `IZoomVideoSDKBroadcastStreamingController`, `IZoomVideoSDKBroadcastStreamingViewer`, `IZoomVideoSDKBroadcastStreamingAudioCallback` and `IZoomVideoSDKBroadcastStreamingVideoCallback`.